The side menu of the Claude mobile apps contains a search panel, which belongs to the group of search boxes that look up items such as projects, artifacts, or members by name. Boxes in this group send the typed terms in the request URL. In a Claude Enterprise organization that uses a customer-managed encryption key (CMEK), terms entered in the panel might be recorded in logs outside that key. The version thresholds of 1.260916 for iOS and 1.261123 for Android concern chat search, a separate kind of search.